**Design note: keeping organization plugins in Claude but out of Claude Code**

*Context.* Our Claude Enterprise organization distributes plugins through marketplaces, a feature of Team and Enterprise plans. Whatever we distribute shows up in chat (web and the Chat tab in Claude Desktop), in Claude Cowork, and in Claude Code sessions where a member signs in with the same Claude account. We want to keep the first two and stop the sync to Claude Code.

*Option 1: turn off Skills.* This does stop skills and plugins from syncing to Claude Code, and it removes the ones that already synced there. It goes too far for us, because plugin marketplaces require Skills to be enabled.

*Option 2: turn off Cowork.* The Claude Code sync is unaffected by this switch, so it misses the goal. Marketplaces require Cowork too.

*Option 3: Claude Code managed settings.* Setting `syncClaudeAiSkills` and `syncClaudeAiPlugins` to `false` stops only the sync, and skills and plugins stay in Claude.

*Decision.* Option 3, with Skills and Cowork left on.

*Scope check.* Before the change, we review the "Inventory" tab in Organization settings > Plugins & skills. It lists every skill and plugin the organization governs, user-created ones included, with source, version, capabilities, audience, and the number of people who used each in the last 30 days. For user-created items we will see metadata and sharing status only, not files. An Owner or Primary Owner can do this review, as can, on Enterprise, a member whose custom role includes managing the organization's libraries.